# Troubleshooting: an approval stopped counting in Claude Approvals after a push

**Symptom.** A reviewer approved the pull request, the author pushed a small change, and Claude Approvals no longer counts the approval, although `.claude/approvals.yml` has a `reuse` key. That key names the earlier approvals and classifier answers that go on counting after a push that changes the diff.

**Check 1: does each matching rule have the key?** A changed file can match several rules. Put `reuse` on every rule that matches the files.

**Check 2: did `claude/diff` answer?** This classifier rates the amount of change since an approval or an earlier answer. When it returns no answer, nothing is kept by a condition that reads it.

**Check 3: was the approval dismissed or the commit replaced?** Look for this condition on the rules for the changed files:

```yaml
    reuse:
      seats: "claude/diff <= same_intent AND claude/code_review = pass"
```

It can preserve people's approvals when the change rates `trivial` or `same_intent` and Claude's review passes on the new commit. Two events still end the approval:

* GitHub dismisses it at a push.
* A force-push changes the diff and replaces the approved commit. Rebasing, amending, and squashing all do this.

**Fix for check 3.** Make `claude/diff` the only classifier in the `seats` condition, which can keep approvals through both events:

```yaml
    reuse:
      seats: "claude/diff <= same_intent"
```

Approvals reads policy files from the default branch, so the edit applies after it merges. Be aware that any `reuse` key that keeps approvals lets an author get an approval and then merge an edit to a protected file without human review, unless you add a rule for that file.